**Writing a script that uploads Safety Case answers. One object key template for every cloud, right?**

You need a template per storage provider. In Enterprise Frontier Safeguards (beta), a response file goes in the bucket that holds your Safety Cases, and its path depends on where that bucket lives.

Amazon S3:

```
review-responses/<case_id>.json
```

A Google Cloud Storage bucket set up with the Terraform file from the Claude Console puts your organization ID in front:

```
<organization ID>/review-responses/<case_id>.json
```

Here `<case_id>` is the ID of the Safety Case you're answering. A correct path isn't enough, because only a file that meets the rules for a valid file counts as a response. Check the file against those rules before your script writes it.